The auto-generated `tool_result` block of the Claude PHP SDK's beta tool runner is closed to modification, as no callback exposes it. An extra field such as `cache_control` requires a result assembled by hand and delivered with `pushMessages()`. In this example, `$block` is a tool call from `$message->content` and `$searchDocuments` is the runnable tool:

```php
$toolResults[] = [
    'type' => 'tool_result',
    'tool_use_id' => $block->id,
    'content' => $searchDocuments->run($block->input),
    'cache_control' => ['type' => 'ephemeral'],
];

$runner->pushMessages(
    ['role' => 'assistant', 'content' => $message->content],
    ['role' => 'user', 'content' => $toolResults],
);
```